Claude can build a complete presentation deck, such as a sales proposal for a client. The user describes the proposal content and the design preferences, and Claude produces slides with considered layouts, clean data visualizations and consistent typography. That first version is a draft, not the finished deliverable. Users should expect to revise it a few times, giving feedback in the same conversation until the deck meets their standards.